The Development Partner Program sets two terms for handling the Claude Code data that a participating organization voluntarily shares with Anthropic. First, Anthropic stores the data securely for up to two years. Second, any of it that is used for model training is not associated with other customer information. The two-year limit also governs data provided before an organization leaves the program.